**Claude Desktop on 3P: app is proxied, agent isn't. Fix?**

You have two options. One is to edit the PAC (proxy auto-configuration) rule that covers your inference host, because the answer for that endpoint decides which proxy the app hands to the agent, the Claude Code engine behind sessions in the Claude and Code tabs. The other is to pin a proxy with the `egressProxyUrl` key in managed configuration. After pinning, you can confirm it at startup in `main.log`, which records a line like this:

```
[egress-proxy] pinned to fixed proxy at proxy.example.com:8080; OS proxy settings ignored
```

The usual causes are a `DIRECT` or SOCKS-only answer for the inference endpoint, or `DIRECT` allowed beside a proxy that accepted no connection when a local Code session started.